**No lawyer on staff. Where does the claude-for-legal worker-classification skill send me to find one, and is it US-only?**

The pointer covers more than the US. For a non-lawyer who needs an attorney, solicitor, barrister or other authorised legal professional, the `worker-classification` skill in Anthropic's claude-for-legal employment-legal plugin says to contact the professional regulator for a referral service. In the US that is the state bar. For England & Wales it names the SRA or the Bar Standards Board. In Scotland, Northern Ireland, Ireland, Canada or Australia it names the Law Society. Anywhere else, the skill refers users to their jurisdiction's equivalent body.